While auditing an inherited codebase for a car-wash loyalty app, a contractor finds calls to three Claude models of different ages: Claude Sonnet 4.5, Claude Haiku 4.5 and Claude Sonnet 5.6. The previous team kept a hand-edited spreadsheet of end dates, and nobody trusts it.

The Model deprecations page of the Claude Platform docs, at https://platform.claude.com/docs/en/about-claude/model-deprecations, lists the lifecycle status and retirement commitment for every model, so the contractor can look up all three there. The platform matters when reading a status, because a retired model may still be available on other cloud platforms. Claude Sonnet 4.5, for instance, is retired except on Amazon Bedrock (bedrock-runtime). Claude Sonnet 5.6 will be retired not sooner than December 21, 2027. To move any of the calls to a newer model, the contractor should see the Migration guides.